**Q: Our Claude Code self-hosted runner is on v2.1.280, and my hook pushes to a full URL rather than `origin`. Session-written git config can't interfere anymore, can it?**

It still can. The runner fixes only some git settings for the `checkout` and `post-session` lifecycle hooks. Everything it doesn't set, such as credential helpers, `url.*.insteadOf` rewrites and filter drivers, is still read from every configuration file, including those a session can write.

A credential helper or filter driver named in such a file runs as a program with your hook's privileges. That configuration can also change where a push goes, even when you pass the URL on the command line. Limit any credential you give git to that one push. Self-hosted environments are in public beta on Team and Enterprise plans.